Priya administers her company's Claude API organization, and before a quarterly cleanup she wants to know which workspaces a particular federation rule has been switched on for. She has the rule's ID but has been keeping track of its workspaces in a spreadsheet that nobody updates.

The Claude API has an endpoint for this question, List Federation Rule Workspaces. It lists the workspaces where a given federation rule is enabled:

```
GET /v1/organizations/federation_rules/{federation_rule_id}/workspaces
```

She puts the rule's ID in the path and sends an OAuth access token with the `org:admin` scope, because Admin API keys are not accepted. The list covers explicit per-workspace enablements only, so for a rule with `applies_to_all_workspaces` or a legacy single `workspace_id`, she checks those fields on the rule itself.